To have Claude mark contract deviations with a team's own severity labels, and screen NDAs against its default term, jurisdiction, and carveouts, the skills to use are `/review-contract` and `/triage-nda`. They apply the team's standards after Claude has a connected document store, a clause-by-clause account of which positions are acceptable, negotiated, or escalated, and past redlines along with a fallback clause library to read. Providing those inputs is how Anthropic's pre-built Legal plugin gets customized.